Paperwork at a used-car dealership goes through an assistant whose instructions contain the vague line "`analyze_form.py` handles field extraction." Nothing says whether Claude should launch the file or study it, and the developer needs one behavior for filling in sale forms and another for explaining the logic to new hires.

Within an Agent Skill, a directory of instructions and scripts, execution intent should be explicit for each script. The wording carries it:

* "Run `analyze_form.py` to extract fields" tells Claude to execute the script.
* "See `analyze_form.py` for the extraction algorithm" tells Claude to read it as reference.

The form-filling steps should use the first phrasing. Execution is the most common case and is preferred for most utility scripts because it is more reliable and efficient. The second phrasing suits complex logic, such as the explanation for new hires.